**Briefing: Tinyphone for a family with several phones and helpers**

*Situation.* A family is considering Tinyphone, a plugin in the Claude marketplace, for a child's iPhone and an older parent's iPhone, with more than one adult helping.

*Cost.* The Tinyphone listing makes one phone free. A second phone takes the family to Tinyphone Pro, which is also what a user's own modes require. Pro is a single payment.

*Alternatives.* The plugin includes a skill named tinyphone-compare. For the child, the relevant comparisons include the kid phones Gabb, Bark Phone, Pinwheel and Troomi. For an older parent, the skill names Jitterbug. It also sets Tinyphone against Screen Time, Assistive Access and three dumb phones, which are Light Phone, Wisephone and Punkt.

*Shared management.* A second skill, tinyphone-family-members, is about who manages a family's phones in Tinyphone. A second parent, a grandparent or a sitter helping out are its examples. The skill covers the roles that these people hold and the act of inviting someone.

*Confirmation.* Inviting someone is among the actions that, according to the listing, Claude checks with the user before carrying out. The full list in the listing has Claude asking before it deletes, erases, restarts or updates a phone, removes a passcode, turns on Lost Mode or invites someone.